**regulatory-legal says my feed provider isn't connected. How do I add it and get the plugin to notice?**

It depends on where you run Claude. The cold-start-interview skill of the regulatory-legal plugin (`anthropics/claude-for-legal`) gives example instructions for two products. In Claude Cowork, go to Settings → Connectors → Add → [provider] → sign in. In Claude Code, add the provider's MCP to your config or add it via `/mcp`. If you set the connector up after the initial interview, re-run the check with:

```
/regulatory-legal:cold-start-interview --check-integrations
```

That flag skips the interview, repeats only the check of what's connected, and rewrites the `## Available integrations` table in your configuration.